**Q: I gave the Claude for Manufacturing setup our shift calendar. I assume whatever it reads there is now just our configuration?**

Not yet. The `onboarding` skill's rule is "Mined is not confirmed." A value Claude reads from one of your files is shown labelled *inferred, from <file>*, and it is never placed in a table of findings as though it were settled. It remains inferred until you say yes to it in the setup step it belongs to, where the question becomes *confirm or correct* and names the file it came from. The shift calendar has a further limit: the production-day boundary, meaning when your production day begins, is still asked directly in Step 4, the time interview, whatever the calendar says.